Claude Console provides prompt cache diagnostics, including the reasons for prompt cache misses. It can diagnose unexpected misses by comparing consecutive requests and identifying where the prompt prefix diverged. Anthropic advises monitoring the prompt cache hit rate carefully, and when hits drop unexpectedly, the cache diagnostics API tells developers exactly where two requests diverged.